**Bug ticket, closed as expected behavior: "Some mockups don't preview in the hillclimb report"**

**Reported.** Our page-design eval builds `report.html` from a hillclimb `state.json` (schema v2). Most attached artifacts preview in the page, but two show only a chip: a 6 MB `brief.pdf` and `deck.pptx`.

**Finding for `brief.pdf`.** An `Attachment` points at its content through `ref`, which can be a path relative to the flow root, a `data:` URI or a URL. Paths are inlined as `data:` URIs at build time when the file is under 2 MB. This brief is larger, so it receives a download chip. A PDF under that limit is displayed by the browser's native viewer in a scrollable embed.

**Finding for `deck.pptx`.** Size is not the cause. PowerPoint files, Word files and anything else without a dedicated kind fall under `file`, and `file` attachments are presented as a download/open chip. The same holds for `url` attachments.

**Previews that do work.**

- `html`: a sandboxed, scrollable iframe
- `image` and `svg`: rendered inline
- `json`, `text` and `code`: a `<pre>` block

All kinds come with a Hide/Show toggle.

**Follow-up request: "Can we see what each rep produced?"** Yes, through the `RepResult`, the record of one repetition of one variant on one case. Its optional `attachment` string is a relative path to that rep's output screenshot. Two more optional fields help with review: `transcript`, a `Turn[]` holding the conversation, and `model`, the id of the producing model as taken from the response.

```json
{ "scores": { "layout": 7 }, "attachment": "shots/home-v2-r1.png" }
```